A volunteer is writing the moderator panel for a debate club's web video room. The panel must list who is present, hand control to someone else and remove a disruptive guest.

In the Zoom Video SDK for Web, both kinds of call sit on `VideoClient`, according to the Zoom plugin's navigation guide. Participant info comes from `getAllUser()`, `getCurrentUserInfo()`, `getUser(userId)`, `getSessionHost()` and `getSessionInfo()`, and from the boolean checks `isHost()`, `isManager()` and `isOriginalHost()`. `getUser` and `getSessionHost` return `Participant | undefined`, so the panel has to handle a missing result.

The host controls are `makeHost(userId)`, `makeManager(userId)`, `revokeManager(userId)`, `removeUser(userId)`, `changeName(name, userId?)` and `reclaimHost()`. Each returns `ExecutedResult`.

```js
const user = client.getUser(userId);
if (user && client.isHost()) {
  client.removeUser(userId);
}
```